**The `user` message that carries the refusal note**

The refusal note is text that tells Claude Opus 5.6 a safety classifier stopped its response. It travels in a `user` message placed after the stopped response. That message opens with one error `tool_result` block for each tool call that didn't run, and the note follows them. One case differs: an application that kept none of the stopped response adds the note as a `text` block at the end of its last `user` message.